**Checklist: narrowing access for Claude apps gateway on Amazon EKS**

Claude apps gateway forwards Claude Code requests to Amazon Bedrock from inside your network. On the EKS track of Anthropic's AWS example (a working example, not a supported production deployment), these items limit what can reach the gateway and what it can reach.

**Permissions.** The pods get credentials through IRSA (IAM Roles for Service Accounts). Two IAM policy documents, `bedrock-invoke.json` and `secrets-read.json`, become managed policies. The second, `claude-gateway-secrets-read`, matters only when pods read AWS Secrets Manager themselves, as the Secrets Store CSI driver's AWS provider does with the mounting pod's service account. If you create the Kubernetes Secrets another way, drop it, which leaves:

```bash
BEDROCK_POLICY_ARN="$(aws iam create-policy --policy-name claude-gateway-bedrock-invoke \
  --policy-document file://bedrock-invoke.json --query Policy.Arn --output text)"

kubectl create namespace claude-gateway
eksctl create iamserviceaccount --cluster <your-cluster> --region "$AWS_REGION" \
  --namespace claude-gateway --name gateway --role-name claude-gateway \
  --attach-policy-arn "$BEDROCK_POLICY_ARN" \
  --approve
```

Otherwise, create the secrets policy the same way and add `--attach-policy-arn "$SECRETS_POLICY_ARN"`.

**Instance metadata.** Under IRSA the AWS SDK exchanges a projected service-account token with AWS STS. An egress NetworkPolicy can therefore deny gateway pods access to the EC2 instance metadata service at `169.254.169.254`.

**Load balancer.** The AWS Load Balancer Controller provisions the internal Application Load Balancer from the Ingress annotations. All names below take the prefix `alb.ingress.kubernetes.io/`.

| Annotation | Value | Purpose |
| - | - | - |
| `scheme` | `internal` | Internal load balancer |
| `target-type` | `ip` | IP targets |
| `certificate-arn` | ACM certificate | Listener certificate |
| `inbound-cidrs` | `<your-corporate-cidr>` | Replaces the frontend security group's `0.0.0.0/0` default |
| `ssl-policy` | `ELBSecurityPolicy-TLS13-1-2-2021-06` | Avoids the legacy default that accepts TLS 1.0 and 1.1 |
| `load-balancer-attributes` | `idle_timeout.timeout_seconds=3600` | Margin above the streaming keepalive |
| `ip-address-type` | `ipv4` | Passes the `/login` private-network check |